The Message Batches API received a higher `max_tokens` cap of 300k on March 30, 2026, for two models: Claude Opus 4.6 and Claude Sonnet 4.6. The higher cap was not automatic, since requests had to include the `output-300k-2026-03-24` beta header. With the header in place, those models could generate longer single-turn outputs, suited to long-form content, structured data and large code generation tasks.